**Sizes are numbers of points**

A value such as `lineHeight: 22` in a Claude Code mod's message style means 22 points, because sizes in the `style` object are written as numbers of points. The object goes to `$.theme.set` and changes how messages look in the Desktop app's Code tab, on Claude Code v2.1.329 or later. To learn which format a property takes, or how far its value can go, look up `ThemeStyle` in the types for your build.